**What's at the back end of the meeting prep doc in Claude for Financial Advisors? I've only seen the first few pages.**

The `/pre-meeting` skill in Anthropic's Claude for Financial Advisors plugin builds a client review prep document, and its layout comes from `skills/pre-meeting/templates/pre-meeting-template.md`. The last four numbered sections of that template are:

- 5. Planning Opportunities
- 6. Proposed Agenda
- 7. Talking Points & Anticipated Questions
- 8. Action Items

These follow the executive summary, the Data Note and the four earlier sections, which cover the client snapshot, relationship signals, what has happened since the last meeting, and the portfolio review.